**Locating permission requests in a remote session transcript**

Permission requests, the answers to them, and requests about tool calls on the user's own computer are all control events in a remote session. The Claude Compliance API's Retrieve remote session messages endpoint returns them under a label separate from `user` and `assistant`. Code that processes these entries should expect mixed contents, because other blocks can sit in the same entry. The label is `control`, the third possible value of an entry's `role` field.